Gareth has a weekend list of chores: rebalance his investments, fill in a lease contract, and update details in his clinic's app. Since Claude can now click around his desktop, he considers handing over the lot.

These are the jobs to keep away from computer use, the beta feature for Pro, Max, and Ultra plans that lets Claude operate the screen in Claude Cowork and Claude Code on Claude Desktop. Anthropic recommends not granting it permission to sensitive apps such as banking, healthcare, or government apps. It strongly advises against using the feature to manage financial accounts or investments, handle legal documents or contracts, process medical or health information, or interact with apps containing other people's personal information, and that list isn't exhaustive. Gareth should decline the permission prompt for such apps and give Claude simple work like research or organizing.